Adjusting single sign-on (SSO) or authentication, asking for audit logs, and changing data retention controls or feedback settings in Claude all require the Enterprise plan. Among the built-in roles, an Admin or a User cannot carry out any of these tasks. The person doing them must be an Owner or the organization's Primary Owner.